**I thought `agent_toolset_20260401` meant Anthropic always provides the built-in tools. A colleague says that's wrong for self-hosted Claude Managed Agents. Who's right?**

Your colleague. In a `cloud` environment the built-in tools do come via `agent_toolset_20260401`. In a `self_hosted` environment tool execution happens on your infrastructure, so the worker process that you run supplies them. There are three ways to get a set:

- the default set of the SDK's `EnvironmentWorker`
- `beta_agent_toolset(env)`
- the fixed set of the `ant` CLI worker

`web_search` and `web_fetch` are the exception to local execution, since both run on Anthropic's servers in either environment type.